**Authenticating to the Workload Identity Federation endpoints of the Claude Admin API**

Workload Identity Federation (WIF) on Claude Platform has three resource types that the Admin API can manage programmatically: service accounts, federation issuers and federation rules. All of their endpoints sit under `https://api.anthropic.com/v1/organizations/`. Each request carries two things: the API version header and an access token, which is an OAuth bearer token with the `org:admin` scope.

These endpoints differ from other parts of the Admin API in one respect. They refuse Admin API keys, so the `x-api-key` pattern shown in general Admin API examples cannot be reused for federation or service-account calls.

How the token reaches the request depends on the client. The SDK and the `ant` CLI read it from the `ANTHROPIC_AUTH_TOKEN` environment variable. In an automated workload configured for federation, they instead exchange the workload's identity token for an access token on their own. Either way the Python client takes no arguments:

```python
client = anthropic.Anthropic()

service_accounts = client.organization.service_accounts.list()

for service_account in service_accounts:
    print(f"{service_account.id}: {service_account.name}")
```

A workload written with curl has no client to do this work. It performs the exchange itself, keeps the minted token in `ANTHROPIC_AUTH_TOKEN`, and sends it in the `authorization: Bearer` header.

The Python SDK exposes the three resources as `client.organization.service_accounts`, `client.organization.federation.issuers` and `client.organization.federation.rules`. TypeScript spells the first one `client.organization.serviceAccounts`. Go and C# capitalize each segment: `client.Organization.ServiceAccounts`, `client.Organization.Federation.Issuers` and `client.Organization.Federation.Rules`. The matching `ant` CLI commands are `ant organization:service-accounts`, `ant organization:federation:issuers` and `ant organization:federation:rules`.